**What `check-gateway` and a test session leave unproven**

`cma-server check-gateway` and a test session are the two ways to try an MCP receiver, meaning an MCP server or gateway, with self-hosted Claude Managed Agents. Both leave one case uncovered: a request that carries a vault credential but no agent token, the signed JWT that names the agent. Neither shows that the receiver rejects such a request. Ask the owner of the receiver to confirm that it refuses a vault credential sent without a token.